It is the morning of a sprint review, and a QA lead needs to answer a simple question: which security findings and quality issues are open on the team's payment service? The data is already in the team's hosted Codacy account.

The `codacy-cloud-cli` skill in the Codacy plugin for Claude Code retrieves this kind of information. It uses the Codacy Cloud CLI, a command-line tool, to query six things on Codacy Cloud: repositories, issues, security findings, pull requests, tools, and patterns. The skill's description says to use it whenever the user mentions Codacy or asks about code quality metrics. A request in Claude Code such as "Show me the Codacy security findings for this repository" matches that description, since it names Codacy and asks for one of the things the skill can query. A question about the service's code quality metrics would match as well.